**Q: Once custom-connector hooks up a new system in Claude for Manufacturing, I assume we have to edit the plugin's other skills so they can read its data?**

That assumption is mistaken, because avoiding such edits is the purpose of the skill's field mapping document. It maps the new system onto the plugin's consolidated dataset schema, defined in `shared/contracts/consolidated-dataset.md`, so that no downstream skill has to change. In the skill's words, a connector that returns data in its own shape "has moved the problem, not solved it." There is a limit: where the schema has no home for a field, Claude is told to say so and stop. The contract then gains the field with a version bump, or the field stays out.